**Contract reviews that skip clauses**

A legal-tech company generates lease reviews for attorneys. Since moving to Claude Opus 5.6, some reviews read crisply but omit points the attorneys expected to see.

Claude Opus 5.6 is a more concise writer than Claude Opus 5.5, and in rare cases it is too terse for detailed work like legal review. When more detail is needed, this text goes in the system prompt:

```text
Do not set yourself a word, page or item target. Keep each point tight, but never shorten the work by leaving points out: the reader uses it as the full record and will not re-read the sources, so anything omitted is lost to them. Keep any summary short and let the body run as long as the material needs.
```

The instruction keeps individual points and the summary brief while letting the body cover everything. Responses become longer and costlier, so it suits only products that need the detail.